The math-olympiad skill in Anthropic's anthropics/claude-plugins-official repository opens with a list called "The five things that change outcomes". The first item is "Strip thinking before verifying". The skill's reason is that a verifier which sees the solver's reasoning is biased toward agreement. The verifier therefore works in a fresh context and is given the cleaned proof only, with the solver's thinking removed.